**Can't start sessions from a Managed Agents agent that worked last month. Nobody edited it. It has a `"global"` geo pin. Ideas?**

Look at the workspace's `allowed_inference_geos` list. Claude Managed Agents (beta) checks an agent's `inference_geo` pin against that list at three points: when the pin is set, when a session is created from the agent, and on every turn of that session. If the list has changed and no longer allows `"global"`, new sessions from the agent are blocked, and sessions already running refuse further turns. Having been allowed at the time you set it doesn't exempt the pin, because workspaces rely on these checks for compliance and data residency.